**Q: Someone told me `anthropic.claude-mythos-5-1` works on Bedrock just like Fable 5.1, with no extra steps. True?**

The ID is real, but the access terms differ. Claude in Amazon Bedrock serves Claude Mythos 5.1 (`anthropic.claude-mythos-5-1`) and Claude Mythos 5 (`anthropic.claude-mythos-5`) on the `bedrock-mantle` endpoint, which hosts the Messages API. Both have limited availability, and using either one requires verification. Claude Fable 5.1 (`anthropic.claude-fable-5-1`) is in another category: it is open to all Amazon Bedrock customers.

You can look up a model's access criteria under Amazon Bedrock model access in the AWS console. Note also that Claude Mythos 5.2 is not on `bedrock-mantle`, because Amazon Bedrock serves it only on the `bedrock-runtime` endpoint.